Anthropic's dcf-model skill, part of the model-builder plugin in the financial-services repository, sets four principles for modeling operating expenses in a discounted cash flow model. Every expense percentage is based on revenue, not on gross profit. Those percentages should decline as revenue scales, which is how the skill has Claude model operating leverage. Sales & Marketing (S&M), Research & Development (R&D) and General & Administrative (G&A) remain separate line items. Operating profit follows from `EBIT = Gross Profit - Total OpEx`.